**When an agent on self-hosted Claude Managed Agents runs a tool, where does that actually execute? Do all my sessions share one container?**

Sessions don't share. In the Docker Compose stack for self-hosted Claude Managed Agents, a set of workers runs each session in a sandbox container of its own. Besides those workers, the stack contains the server and the PostgreSQL database that the server uses.

The agent's tools execute in containers on your Docker host, meaning the same machine on which you started the stack. That is why the choice of machine matters: run the stack on one that holds nothing you need to protect. The Compose stack is also intended for development only, so don't treat it as a production setup.